**Two ways to reach Claude on Google Cloud, compared**

Google operates Vertex AI, where Claude is called "Claude Models on Google Cloud (Google managed)". Anthropic operates "Claude Models on Google Cloud (Anthropic managed)". The names are close and the behavior differs.

| Topic | Anthropic managed | Vertex AI |
|---|---|---|
| Python client | `AnthropicGoogleCloud` (beta) | `AnthropicVertex` |
| Feature set | The Claude API's, apart from documented platform exceptions | Its own |
| Date in older model IDs | Follows a hyphen | Follows `@` |
| Location | Stays `global` | Regional and multi-region endpoints exist |

The second row shapes design work. A feature limit learned on Vertex AI says nothing about the Anthropic managed platform, which should be reasoned about as the Claude API. `AnthropicVertex` is the wrong client for it.

The last row affects the order of a migration. Since no regional or multi-region endpoint has a counterpart, a team checks its data-location needs before anything else. It then completes first-time setup, grants `roles/claude.user`, swaps the client, supplies the project and workspace ID, and changes `@` to a hyphen in older dated model IDs.

US-only inference is a request field rather than a location. Every request that needs it carries this fragment in its body:

```json
{"inference_geo": "us"}
```

The price multiplier for such requests is 1.1x, the same as on the Claude API.

Model access deserves a test after the switch. When a request for a model returns a 404 `not_found_error`, the organization has no access to that model, and the application has to use a different one.